Amplitude and Pendo are the two product analytics tools that Anthropic's product-management plugin includes as MCP connections, which link the plugin to external data sources. The README for the plugin, in the knowledge-work-plugins repository, lists their purpose as "usage data, metrics, and behavioral analysis." Product analytics is one of the seven categories of connection that come with the plugin.